# Handover memo: the nightly inventory agent

You are taking over one scheduled deployment in Claude Managed Agents, which is in beta on the Claude API (header `managed-agents-2026-04-01`). A deployment starts agent sessions by itself on a cron schedule. Here is why ours is configured the way it is.

**The schedule.**

```json
{"type": "cron", "expression": "30 4 * * *", "timezone": "America/New_York"}
```

Read the expression as POSIX cron, in the order `minute hour day-of-month month day-of-week`: minute 30 of hour 4, every day. For comparison, `"0 20 * * *"` is 8:00 PM daily. If you rewrite it, the Claude Console can generate and validate cron expressions.

People sometimes ask to move the job to 1:30 or 2:30 AM. Please decline. The inventory count has to happen exactly once per night, and the 1–3 AM local window is where daylight saving changes cause trouble: a time skipped in spring is not triggered, and a time repeated in fall fires twice. Staying outside that window avoids both, and so would switching the schedule to UTC.

**The spending cap.** We set it on the existing deployment with the Python SDK:

```python
updated_deployment = client.beta.deployments.update(
    deployment.id,
    budget={
        "type": "limit",
        "max_list_cost": {"amount": "2000", "currency": "USD"},
    },
)
print(updated_deployment.budget.max_list_cost.amount)  # 2000
```

The printed `2000` is a number of cents, which makes the cap $20. Treat it as a limit on a single night. The deployment copies the cap onto every session that it starts, so each run may spend up to about $20 USD, and no total is enforced across runs. If someone makes the schedule hourly, every one of those hourly runs gets its own $20 allowance.